Years ago someone on a furniture retailer's team hardcoded a sampling value of 0.9 into the product description writer. Tried against `claude-opus-4-8` with the OpenAI SDK, every call now fails with status 400.

The culprit is `top_p`. The OpenAI SDK compatibility layer, which routes OpenAI-style requests to the Claude API, hands `top_p` through to the model. Claude 4.7 and later models and Claude Mythos Preview accept only the default, `0.99`, and answer any other value with a 400 error. Removing the field fixes the writer:

```python
response = client.chat.completions.create(
    model="claude-opus-4-8",
    messages=[{"role": "user", "content": "Describe this oak bookshelf."}],
)
```

A second rule is worth checking during the cleanup: setting `temperature` and `top_p` together in one request returns a 400 error as well.